The environment variable `AWS_DEFAULT_REGION` gives the beta SDK client for Claude Platform on AWS a region only after two earlier places come up empty. First comes the client's own region option (`aws_region` in Python), then `AWS_REGION`, and `AWS_DEFAULT_REGION` is tried after those. A value in `AWS_DEFAULT_REGION` therefore does not override either of them. All the SDKs follow this order except Java, which reads the environment only when `AwsBackend.fromEnv()` is called.